To find out what data a Zoho CRM account holds, Claude can look through its modules and field schemas, and it can run queries written in COQL. Those queries reach custom modules as well as standard ones, and they can filter, sort, group, and paginate results. The Claude marketplace listing for the Zoho CRM connector groups these abilities under the capability named Insights.